**Why did Claude Code change models on me? I picked one and it announced it was using another.**

Check whether you saw this line:

```
Switched to <fallback> because <model> is not available
```

It means the model is not available to your account, so Claude Code moved to a fallback model, a substitute that it names in the message. The placeholders tell you which model was unavailable and which one replaced it.

A similar-looking message is handled differently:

```
The model ... is not available on your <provider> deployment
```

That one concerns your deployment with the named provider, and the fix is written in the message itself. Read it to the end and follow the step it gives.